**Q: Weird one: in my Claude Code mod, some huge `$.http.fetch` responses come back cut short and others throw an error. Why the two behaviors?**

The difference is the `Content-Length` header. A response body is limited to 4 MiB. Normally `text` holds the first 4 MiB and the rest isn't read, which gives you the shortened result. When `Content-Length` declares more than 4 MiB, the call rejects instead, with a reason that ends `is over the 4194304-byte limit`.

The call ignores that header in some cases. On a 204, 205, or 304 response it is ignored on Claude Code v2.1.299 or later. It is also ignored when the last request after any redirects uses `HEAD`, which requires v2.1.296 or later.